The browser's major version accompanies its family in two storage situations that Claude for M365 reports to Anthropic: a database refusing to open, and a page that stops using a database until it reloads. The family is also reported when a database is created, is slow to open, or opens without its tables, and when an operation on saved chat history fails. These details are attached to the add-in's metrics for those database and chat history events, which are sent with its other metrics.